**People here use Claude inside Word on the web and in Google Sheets. Are those cloud sessions in the Compliance API, and how are they tagged?**

Both come from the local session endpoints (`/v1/compliance/apps/sessions/local`, Claude Enterprise only), even in web apps. The `product_surface` field names the app. Claude for Microsoft 365, in desktop or web apps, uses:

```
office_agents/excel
office_agents/powerpoint
office_agents/word
office_agents/outlook
```

The Claude add-ins for Google apps use:

```
office_agents/google_docs
office_agents/google_sheets
office_agents/google_slides
```

Handle a bare `office_agents` value too. It doesn't identify the app and can come from either the Microsoft 365 or the Google add-ins. Microsoft 365 coverage is stable, and the Google add-ins are in beta.